A developer of a chess-training agent wants it to search hundreds of saved opening notes for every mention of the Sicilian Defense, and she is looking for a special lookup call for its long-term notes. Claude Managed Agents has no dedicated memory tools, because persistent notes appear as ordinary files.

The notes go in a memory store (public beta), a collection of small text documents that lasts across sessions. Once attached at session creation, each store is a directory in the session container at `/mnt/memory/<store-name>/`. The agent works on it with its standard file tools: `bash`, `read`, `write`, `edit`, `glob` and `grep`. It can list the note files with `glob`, find the Sicilian with `grep` and open a match with `read`. With `"read_write"` access, the default, it can also add new analysis using `write` or `edit`.